**Reference card: PHP SDK names for project reports**

This card maps the URL parameters of the Usage and Cost Analytics API to the PHP SDK. Grouping and filtering by project and project tag is in beta (header `analytics-usage-cost-2026-08-24`) on the usage and cost endpoints.

| URL name | PHP name | What to pass |
| --- | --- | --- |
| `group_by[]` | `groupBy` | The text after `group_by[]=`, such as `claude_project_id` |
| `claude_project_ids[]` | `claudeProjectIDs` | Project IDs |
| `tags[claude_project]` | `tags`, with `claudeProject` inside | Each tag key and its values |
| `ending_at` | `endingAt` | The end of the range |
| `time_bucket_width` | `timeBucketWidth` | `1d`, `1h` or `1m` |

**Spelling.** PHP writes `claudeProjectIDs` with a capital `D`, while Java writes `claudeProjectIds`. The two languages share `groupBy`, `claudeProject` and `endingAt`.

**Filter shape.** A project tag filter nests each key and its list of values one level under the project entry. In JSON the shape is `{"claude_project": {"cost_code": ["CC-4410"]}}`. The SDK writes those keys and values into the URL, where they can appear in request logs.

**Encoding.** Give the SDK a value such as `R&D` unchanged, because it encodes keys and values for you, as the `ant` CLI does. Manual encoding belongs only in a URL that you write yourself. There, encode values that contain spaces or special characters such as `+` or `&`, so `R&D` becomes `R%26D`, and encode any `+` or `=` in a key. If you test that URL with cURL, add `-g` so the brackets are sent as written.

**When `endingAt` is mandatory.** A request whose `groupBy` includes a project or project tag must set `endingAt` if it sets `timeBucketWidth` or includes another dimension such as `model`.